A student society president is curious about Anthropic's campus role and would rather hear from someone who has held it than read a list of duties.

Anthropic publishes a testimonial from Zain Mirza of LSE about Claude Campus Ambassadors, its program for students leading AI initiatives. Mirza said: "Being a Claude Ambassador has been one of the most rewarding parts of my university experience—from planning packed-out AI events to giving direct feedback to the team to shape the future of education." Mirza also reported building friendships and growing their network threefold, and described Anthropic as "arguably the most exciting company in the world." For the society president, the account names concrete activities, event planning and direct feedback to the team, though it reflects one ambassador's own experience.